While debugging, a site reliability engineer set `OTEL_METRICS_EXPORTER=console,otlp` to watch Claude Code's metrics. Since then, machine names have vanished from his backend, although `OTEL_RESOURCE_INCLUDE_HOST=1` is still set on v2.1.326 or later.

The `console` exporter is the cause. If any of `OTEL_METRICS_EXPORTER`, `OTEL_LOGS_EXPORTER`, or `OTEL_TRACES_EXPORTER` lists `console`, the `host.name` and `host.id` attributes go missing. Once it is removed from all three, they arrive at his other exporters.

He should also check per-signal endpoint variables such as `OTEL_EXPORTER_OTLP_METRICS_ENDPOINT`. A value that isn't a URL has the same effect, so a bare `10.0.0.1:4317` needs a scheme:

```bash
export OTEL_METRICS_EXPORTER=otlp
export OTEL_EXPORTER_OTLP_METRICS_ENDPOINT=http://10.0.0.1:4317
```